**`suggestions` and `updatedPermissions` in the Claude Agent SDK**

`suggestions` is an array of ready-made `PermissionUpdate` entries, which are proposed permission updates. It arrives on the third argument of the `canUseTool` approval callback (`options` in TypeScript, `context` in Python's `can_use_tool`). To apply an entry, the callback echoes it back in its allow result under `updatedPermissions`, or `updated_permissions` in Python. The user is then not asked again for that kind of call. TypeScript callbacks should skip this choice when the options carry `suppressAlwaysAllowRule: true`, a hint that requires Agent SDK v0.3.268 or later and is absent from the Python `context`.